**Is `--disallowedTools` ignored when only managed permission rules apply?**

*I remember my `--disallowedTools` rules vanishing partway through a Claude Code session on a machine with `allowManagedPermissionRulesOnly`. Is that flag just unsupported there?*

It's supported. With `allowManagedPermissionRulesOnly` set in managed settings, rules from `--disallowedTools` still apply, and so do the current session's `deny` and `ask` rules. They stay in force even after Claude Code reloads settings mid-session. The reasoning is that these rules only restrict, so they can never widen what the managed rules grant.

What you saw matches older behavior. Before v2.1.257, Claude Code dropped those command-line and session rules the first time settings reloaded. From v2.1.257 on, they survive the reload.